**A release run that promotes nothing**

Some runs of a plugin release pipeline end with no build to promote. Even then, the pipeline for a Claude Enterprise organization should tell the Plugins API which version it wants served, whether or not members already have that version. Success renews the pin (the hold on one version) through the API and cancels any wait. Store the ID of every version the pipeline sets, since reading the value back from the plugin could return a version someone saved in claude.ai. The call is `POST /v1/organizations/plugins/{plugin_id}` with `served_version_id` set to the stored ID.